Before a marketing team adds a new tool, their IT administrator likes to write down what it contains and which server it talks to. This week the request is for the DoubleVerify plugin for Claude, which is marked Beta in the Claude marketplace.

The plugin's listing gives him the inventory under "What's included." There is one connector, named Dv, and it connects to mcp.doubleverify.com. Alongside the connector come three skills: dv-feedback, dv-program-context and dv-reporting. The dv-feedback skill records feedback that a user volunteers about the plugin, dv-program-context settles which program a chat uses when a data tool needs one, and dv-reporting is the required entry point for DV Pinnacle data access. DV is short for DoubleVerify. His note therefore has four entries and one hostname.